Which requests carry your key after you give it to Claude for a plugin's website? Only the ones your plugins are allowed to send to that particular site. This limit, together with secure storage by Anthropic, applies to the API keys that you save for sites used by Claude Science plugins, the research and life sciences plugins in Claude.